Dana manages laptops for a state transportation agency and is about to push a coding tool's configuration to four hundred machines at once. She would rather find a mistake on one laptop than on all of them.

For the Claude Code command-line tool on Claude for Government, where it is in early access, the right move is a single-device trial before the wider rollout. From an administrator account, Dana places the managed settings (the system-level configuration that sends users to the agency's sign-in) on one device, at the location for its operating system. As files, those are `/Library/Application Support/ClaudeCode/managed-settings.json` on macOS, `C:\Program Files\ClaudeCode\managed-settings.json` on Windows, and `/etc/claude-code/managed-settings.json` on Linux.

She then switches to an ordinary user account to run the confirmation checks: the sign-in screen, `claude doctor`, `/status`, and a test change to organization settings.